**Code review: an incremental export of Compliance API remote sessions**

This cURL request comes from a Claude Enterprise export job. `$NEWEST_UPDATED_AT` is the largest `updated_at` from the previous poll. The job reads one page and skips transcripts whose `updated_at` is unchanged.

```bash
curl --fail-with-body -sS -G \
  "https://api.anthropic.com/v1/compliance/apps/sessions/remote" \
  -H "x-api-key: $ANTHROPIC_COMPLIANCE_ACCESS_KEY" \
  -H "anthropic-version: 2026-10-21" \
  --data-urlencode "updated_at.gte=$NEWEST_UPDATED_AT" \
  --data-urlencode "user_ids[]=user_01WxYzAbCdEfGhJkMnPqRsTu"
```

**Missing order.** An `updated_at.*` filter needs `order_by=updated_at`, so this returns a 400. With that order, the list gives sessions active since the bound, least recently active first, where `updated_at` marks the latest transcript activity. Entries from slightly before the bound can appear.

**Forbidden filter.** Adding the order alone still yields a 400, since `organization_ids[]` is the only other filter it permits. Remove `user_ids[]`. These polls also have their own rate limit.

**Wrong bound.** `updated_at` can trail activity, by 1 hour or more during a long turn, and times aren't always stored in order. Use about 2 hours before the start of the last completed run, meaning one that reached a `null` `next_page` and fetched its transcripts. Seed the export with one full default-order listing, which counts as a run.

**Paging and duplicates.** Send `next_page` back as `page`, repeating all parameters, until it is `null`. Sessions recur, so keep the latest entry per `id`, always refetch the transcript, and deduplicate messages on `id`.

The revised first page uses `$LAST_RUN_START_MINUS_2H` for the corrected bound:

```bash
curl --fail-with-body -sS -G \
  "https://api.anthropic.com/v1/compliance/apps/sessions/remote" \
  -H "x-api-key: $ANTHROPIC_COMPLIANCE_ACCESS_KEY" \
  -H "anthropic-version: 2026-10-21" \
  --data-urlencode "order_by=updated_at" \
  --data-urlencode "updated_at.gte=$LAST_RUN_START_MINUS_2H" \
  --data-urlencode "limit=500"
```